Before bumping dependencies, a Ruby developer at a wedding-planning service searches the codebase and finds `betas` hard-coded to `managed-agents-2026-04-01` on its Claude Managed Agents memory store calls. She wonders whether to leave it, extend it or change it.

She should change it. On July 2, 2026, the SDKs began sending the `agent-memory-2026-07-22` beta header instead of `managed-agents-2026-04-01` on all memory store calls. The versions were Ruby 1.55.0, Python 0.116.0, TypeScript 0.110.0, Go 1.56.0, Java 2.48.0, PHP 0.36.0, C# 12.35.0 and CLI 1.16.0.

Code that passes `betas` explicitly on memory store calls needed to replace the old value with `agent-memory-2026-07-22` rather than add a second one, because sending both on those endpoints returns a `400` error. Her upgrade to Ruby SDK 1.55.0 should include that swap.